An enterprise that already runs a BI or reporting pipeline can load into it the usage of Claude's add-ins for Excel, PowerPoint, Word, and Outlook, together called Claude for M365. The tool for that job is the Claude Enterprise Analytics API. One condition governs it: people must be signing in to the add-ins directly with their Claude accounts. If requests instead route through a third-party platform, for example Amazon Bedrock or an LLM gateway, the administrator tracks usage in the cloud provider's billing console and the gateway's logging.